One federation profile can authenticate more than the Claude SDK and the `ant` CLI. The reason is a shared rule for choosing the active profile, the named configuration file holding Workload Identity Federation parameters: check the `ANTHROPIC_PROFILE` variable, then the `active_config` file in the configuration directory, then fall back to `default`. Two further tools follow that rule and so authenticate from the profile without extra steps. They are Claude Code and the Claude Agent SDK.